**Totals and identifying details around a TRES transaction diagram**

Three figures summarize a transaction beneath its flow diagram: total sent in red, total received in green and gas paid in orange, one card each in a 3-column grid. Values such as `−$272,910`, `264K LP` or `0.127 ETH` are kept under 12 characters, and if multiple assets moved, a sublabel breaks them down by token. Above the diagram, a single line gives the abbreviated hash in a monospace pill followed by chain, date, function name and a success mark. This layout is defined by tres-tx-story in the TRES Finance plugin for Claude Code.